**Finding the subscription behind an MCP tool list notification**

A Model Context Protocol client that receives word of a changed tool list can tell which subscription the message relates to by reading its metadata. With MCP version 2026-07-28, the identifier of the `subscriptions/listen` subscription does not sit directly under `params`. It is nested one level deeper, in `params._meta`, and the key holding it is `io.modelcontextprotocol/subscriptionId`. Here the value is `listen-1`:

```json
{"jsonrpc": "2.0", "method": "notifications/tools/list_changed", "params": {"_meta": {"io.modelcontextprotocol/subscriptionId": "listen-1"}}}
```